A product lawyer is reviewing a modest AI feature and hopes for a shorter process than a full review. She asks whether some fixed statute's categories will decide that, or her company's own rules.

In Step 1 of the `aia-generation` skill, from the ai-governance-legal plugin in Anthropic's anthropics/claude-for-legal repository, the risk track (fast or full) is chosen before intake begins. The tier definitions and the fast-track criteria come from two sections of the team's practice profile, `~/.claude/plugins/config/claude-for-legal/ai-governance-legal/CLAUDE.md`: `## Use case registry` and `## Governance tiers`. They do not come from any hardcoded regime-specific framework. Outside law still enters the AI impact assessment: the skill has Claude research the applicable risk classification framework for each regime in the user's regulatory footprint, meaning the regimes that the profile lists as applying.